After months of running a podcast show-notes writer as a Managed Agents agent on Amazon Bedrock with Claude Sonnet 5.6, its maintainer decides that single direct requests would be simpler. She assumes her thoroughness setting will move over unchanged. That setting is effort, which governs how many tokens Claude spends responding, and on Amazon Bedrock its model coverage depends on the API.

Claude Fable 5.2, Claude Mythos 5.2, Claude Opus 5.6, Claude Opus 4.6, Claude Opus 4.5, Claude Sonnet 5.6 and Claude Sonnet 4.6 appear for Managed Agents but not for the Messages API. Claude Mythos 5 is the reverse case: Messages API yes, Managed Agents no. She can stay on Managed Agents, where `effort` sits on the agent's model object, or switch to a model listed for both, such as Claude Sonnet 5.5, and send `output_config.effort` on each Messages API request.